**Q: How many actions does it take to make webhooks untouchable for a CI role? This is Claude Platform on AWS, and I count three: create, update, delete.**

Your count is one short. Blocking every write route under `/v1/webhooks` takes four denied AWS IAM actions:

```text
aws-external-anthropic:CreateWebhook
aws-external-anthropic:UpdateWebhook
aws-external-anthropic:DeleteWebhook
aws-external-anthropic:RotateWebhookSecret
```

The fourth, `RotateWebhookSecret`, authorizes `POST /v1/webhooks/{id}/regenerate_signing_secret`, the call that regenerates a webhook's signing secret. It is a separate action from `UpdateWebhook`, so denying the first three leaves that route open. Wildcards won't catch it either: `Create*`, `Update*` and `Delete*` all fail to match `RotateWebhookSecret`.